Daniel manages infrastructure for a retailer with two engineering groups. One group works on Amazon's cloud and the other on Google's, and both have asked for Claude training that matches the environment they use every day.

Claude Academy has a course for each. The first group should take Claude with Amazon Bedrock, which has 65 lessons and 8 quizzes. The second group should take Claude on Google Cloud, which has 66 lessons and 9 quizzes. The two are close in size, so Daniel can expect a similar number of lessons for either team. He can send both groups to the Claude Platform page at academy.claude.com/products/platform, where the two courses appear in the "Learn more" list.